Kenji, a firmware engineer, tries to log in from the Claude chat panel in VS Code and gets stuck. The sign-in screen shows a message ending with `managed by your organization and must be completed in the terminal.`, and he has never used Claude outside the editor.

The first thing to try is updating the Claude Code VS Code extension. Signing in to a Claude apps gateway from the chat panel requires Claude Code v2.1.316 or later, and the gateway URL must already be set on his computer.

If the message is still there after the update, or Kenji prefers not to update, he can finish in the terminal. He installs the Claude Code CLI (the command-line version of Claude Code), clicks **Run `claude` in terminal**, and enters this command there:

```
/login
```